**Getting a plain-text pull request number over SSH or tmux**

Over SSH or tmux, Claude Code may be unable to tell whether the terminal supports hyperlinks, yet it still outputs a link for the number at the right edge of an agent view row. That number appears when a background session opens a pull request (`#1234`) or a GitLab merge request (`!1234`), and it persists after follow-up messages. If you want the number as ordinary text with no link in the research-preview `claude agents` screen, the setting to use is `FORCE_HYPERLINK=0`.